`enabled` is cleared when a Claude Tag channel or workspace resource in Terraform omits it, and the result depends on what was stored. Clearing a stored `false` turns Claude on unless the inherited value is `false`. Clearing a stored `true` turns Claude off if the inherited value is `false`. When no settings level sets `enabled`, Claude is on. To keep Claude off, declare this in `settings`:

```hcl
enabled = false
```

The Claude Tag API is in beta for Claude Enterprise organizations only.